The sidebar of a circuit-board design tool should show a spinner for each routing job that Claude has started. The worker finished one job seconds ago, but its output hasn't been added to the conversation yet. Is the call over?

Not from the API's view. With async tools on the Claude Messages API, an async call is a call whose first result, the one in the `user` message right after it, has `status: "running"`. It counts as running until its final result is in `messages`. A final result is any `tool_result` block for that call without the running status.

Finishing the job on the worker changes nothing until that block is sent. The application tracks running calls itself, because the API doesn't report them, and its loop must not exit when Claude ends a turn while a call is running.

The request declares `{ "type": "wait_20261101", "name": "wait" }` and uses Claude Opus 4.8 or newer, such as `claude-opus-5-6`.